While building an internal dashboard in Go, Mei wrote one helper to render a team's Claude Code configuration. It compiles for a single team's lookup but fails with a type mismatch on items from the all-teams listing.

The two beta methods of the Anthropic Go SDK's `RBACGroups` service, which handles Claude Code managed settings per RBAC (role-based access control) group, return different types:

```go
groups := client.Beta.Organization.ClaudeCode.ManagedSettings.RBACGroups
page, err := groups.List(ctx, anthropic.BetaOrganizationClaudeCodeManagedSettingRBACGroupListParams{})
one, err := groups.Get(ctx, rbacGroupID, anthropic.BetaOrganizationClaudeCodeManagedSettingRBACGroupGetParams{})
```

`List` calls GET /v1/organizations/claude_code/managed_settings/rbac_groups and yields `*pagination.PageCursor[anthropic.BetaClaudeCodeRBACGroupManagedSettingsSummary]`, a page of summaries. `Get` calls GET /v1/organizations/claude_code/managed_settings/rbac_groups/{rbac_group_id} and yields `*anthropic.BetaClaudeCodeRBACGroupManagedSettings`. Mei uses `List` for the overview table and calls `Get` with a group ID for the detail view that her helper renders.